A bicycle rental service is rolling back its self-hosted Claude Managed Agents stack on Docker Compose. The engineer has two directories, one for the old release and one for the new, and needs only the database running so that the backup can be loaded. He isn't sure where to run each command.

First, he runs `unset CMA_SANDBOX_WORKSPACE_KEEP`, since a value in the terminal can turn idle cleanup back on. He then shuts the stack down in the Compose directory where it was last started. After a failed redeploy, that is the old directory.

```bash
docker compose down
```

Next, he goes to the old Compose directory and stays there for the rest of the restore. From there he starts the database alone:

```bash
docker compose up -d --wait postgres
```

With only `postgres` up, the stack is ready for the second database to be created and loaded.